Statistics and charts are within reach when Claude runs code server-side through the Claude API, because the needed libraries are already in place. For visualization, Claude can import matplotlib or seaborn. For data science, the choices are numpy, pandas, scipy, statsmodels and scikit-learn. All seven ship with the Python 3.11 container of the code execution tool, where installing anything extra at runtime is not possible.